**Errata for an internal wiki page on Claude Platform, filed in early October 2026**

Four statements on the team wiki had gone stale. Each is quoted with its correction.

*"Claude Sonnet 4.5 has no end date."* Anthropic announced the deprecation of Claude Sonnet 4.5 (`claude-sonnet-4-5-20250929`) on September 30, 2026, and scheduled its retirement on the Claude API for November 30, 2026.

*"Dreams does not support Claude Sonnet 5.5."* On October 1, 2026, Dreams added three models: Claude Opus 5.5, Claude Fable 5.1, and Claude Sonnet 5.5. Dreams was still a research preview at that date, and the wiki should say so.

*"Admin API calls in the SDKs are reachable only through `client.beta.organization`."* The releases of September 30, 2026 placed the out-of-beta Admin API methods under `client.organization`. The versions were Python SDK 1.10.0, TypeScript SDK 0.130.0, C# SDK 12.52.0, Go SDK 1.77.0, Java SDK 2.67.0, PHP SDK 0.53.0, and Ruby SDK 1.75.0. Version 1.37.0 of the `ant` CLI offered them as `ant organization`. The older names `client.beta.organization` and `ant beta:organization` were kept in those releases.

*"Read a file's name from `filename` on its Activity Feed entry."* From September 24, 2026, the Compliance API Activity Feed stopped returning file names, project document names, and artifact titles. On file, project document, and artifact activities, `filename` and `title` were always empty or omitted, even for activities recorded before that day. The corrected instruction is to take the ID on the activity and look up the name or title with a Compliance Access Key that has the `read:compliance_user_data` scope.